Four bond analysis needs each have a tool in the LSEG Financial Analytics Plugin. Option-adjusted spread (OAS), effective duration, key rate durations and convexity come from `fixed_income_risk_analytics`. Price and yield under parallel rate shifts come from `yieldbook_scenario`. Schedules of future coupon and principal payments are projected by `yieldbook_cashflow`, and reference data (issuer, maturity, coupon, ratings, sector, security type) is supplied by `yieldbook_bond_reference`. Together these LFA MCP Server tools form the Fixed Income Analytics (YieldBook) category, `~~yieldbook`.